How does a TypeScript client name its workspace if its Claude API key is not tied to a single one? It supplies the workspace ID, a string beginning with `wrkspc_`, in a request header. The place to set it is the client constructor, whose `defaultHeaders` option takes an object of header names and values. The header name to use is `anthropic-workspace-id`.

```typescript
// key not scoped to one workspace
const client = new Anthropic({ defaultHeaders: { "anthropic-workspace-id": "wrkspc_..." } });
```